Tomás has just inherited a network setup from a colleague who left, and it relies on ngrok. He can see that it works, but he cannot explain to his manager where requests go or why some addresses behave differently from others. He wants the concepts before he changes anything.

For that, the Ngrok Agent Skills plugin in the Claude marketplace includes ngrok-engine. This skill is a reference for ngrok's traffic model: it explains what an endpoint is and what happens to traffic at the edge. It covers three endpoint types, which are agent, cloud and internal, and it also covers bindings and the protocols HTTP, TLS and TCP. Those topics give Tomás the vocabulary to sort the inherited endpoints by type and by protocol and to describe the setup accurately.